# Timeline of an upgrade from 0.16.0 with autoscaled servers

This sequence fits self-hosted Claude Managed Agents on Kubernetes when the starting release is 0.16.0 or earlier, the servers are autoscaled, and they are stopped for the upgrade.

**Phase 1: the old release is serving.** Extra work for special setups belongs here unless a particular case says otherwise, and any changed setting goes only into the new release's files. One task can't wait: the upgrade can permanently delete the `/workspace` volumes of sessions that were deleted or lost in a restore. List those sessions once per environment, substituting its namespace for `cma`:

```bash
kubectl -n cma logs deployment/cma-dispatcher --since=6m \
 | grep "could not check the claim's session" | grep "403 Forbidden"
```

Read the value after `session_id` on each line. New lines arrive every 5 minutes, so repeat the command later if an expected session is absent. Then use your own Kubernetes tools to copy out whichever files you need.

**Phase 2: the servers are stopped.** From this state, the server's usual `helm upgrade` command leaves them at zero replicas. Add these options to it, and keep them on every retry if the command fails:

```bash
--set server.autoscaling.enabled=false --set server.replicas=2
```

**Phase 3: the servers are ready.** Run the same `helm upgrade` again, this time without the two options, which restores autoscaling. The server count dips to one for a short time, and that dip is expected. Should Helm report a conflict while you restart the servers, apply the fix for `.spec.replicas` conflicts.